**Worked example: a CSV analysis app built as a Claude-powered artifact**

Anthropic's July 25, 2025 article reported that early users of Claude-powered artifacts, which are apps made in the Claude app that call Claude through an API, had built data analysis apps in which people upload CSVs and ask follow-up questions in natural language. Suppose that Maria wants to make one and pass it to a colleague, Tom.

**Building.** Maria enables the interactive artifact capability in the Claude app and describes her goal: an app that accepts a CSV file and lets the user ask questions about it. Claude writes the code. If her first test reveals a bug, she tells Claude what happened, because Claude can debug and improve its own code based on feedback.

**Sharing.** When the app is ready, Maria sends Tom a link. Sharing is instant, and she goes through no deployment process.

**Paying.** Tom uploads a file and asks several questions. The API usage from his session counts against Tom's subscription rather than Maria's, so she pays nothing for it.

The same sequence of describing, refining, and linking applies to other kinds of app. Anthropic's list of early projects also included writing assistants that help with everything from scripts to technical documentation, and agent workflows that orchestrate multiple Claude calls to handle complex tasks.